# Questions and answers: titles and cross-slide consistency in Anthropic's pptx skill

The pptx skill in the anthropics/skills GitHub repository is Anthropic's set of instructions for Claude on PowerPoint decks. Several of its rules concern how slides relate to one another.

**Must every title sit in the same place?**
Content slides that carry the title at the top must share the same title position, font, size and alignment. A different slide type may depart from this. A section divider with its title mid-slide is the skill's example.

**Do charts follow a similar rule?**
Axis labels and data labels use one color, font and size on every chart in the deck. Variation is allowed only where a chart needs it, such as a second axis, a highlighted series or a label sitting on a dark bar.

**How are these inconsistencies found?**
They are found in visual QA, where the slides are converted to images and inspected. The checklist says to "compare slides with each other, not only each slide with itself," looking across slides of the same type for titles at different heights and chart labels that look different.

**May Claude underline a title with an accent line?**
The skill says never to do so. It regards accent lines under titles as a hallmark of AI-generated slides and names whitespace or background color as the alternatives.

**What if a template already has title decoration?**
The checklist warns that template decoration can be mispositioned after text is replaced. An underline placed for a one-line title ends up in the wrong place when the new title wraps to two lines.

**What else does the checklist cover?**
It includes overlapping elements, gaps under 0.3", edge margins under 0.5", uneven gaps, low-contrast text or icons, overly narrow text boxes, words split across lines and leftover placeholder content.